Prompt caching entered the Claude API as a beta feature on August 14, 2024. It let developers cache prompts and use them again, with two stated benefits: latency lower by up to 80 percent and costs lower by up to 90 percent. Both figures are upper bounds. On December 17, 2024, prompt caching became available in the Claude API without a beta header.